**After months of testing we've piled up uploads in Claude's Files API. Does the Go SDK give me a way to see what's there and remove the junk?**

Yes. Alongside `client.Files.Upload`, the Claude API Go SDK has four methods for managing Files API files. For your cleanup, `client.Files.List` shows the files and `client.Files.Delete` removes one. The other two are `client.Files.GetMetadata`, which fetches a file's metadata, and `client.Files.Download`, which is the download method. All of them sit under the same `client.Files` that you upload through. Because the Files API is out of beta, you send no beta header, and using it that way needs SDK 1.65.0 or later.